**I'm applying for Enterprise Frontier Safeguards for a government agency and the portal wants a "business check." Should I just click through it?**

Hold off. When the Verification Portal, Anthropic's site for applying to programs, asks a government agency for a business check during the Enterprise Frontier Safeguards (EFS) application, talk to your Anthropic account team or [contact support](https://support.claude.com/en/articles/9015913-how-to-get-support) before you start the check.

Agencies are handled differently from companies elsewhere in the application for EFS, which is in beta. Each government agency applies separately, and as a public body it provides a government web page that names it while skipping the finance figure, majority owner and registration details.